**Q: Which Zoom scope gets a participant identifier code?**

There are two, and they differ only in their final part. Zoom's "Get participant identifier code" endpoint belongs to the Participant group of the Conference Room Connector (CRC) API. The granular scopes reference in the Zoom plugin, which is part of Anthropic's knowledge-work-plugins repository, lists these scopes for it:

```
crc:read:participant_identifier_code:admin
crc:read:participant_identifier_code:master
```

Both use the `crc` prefix, the `read` action and the resource name `participant_identifier_code`. It is the only endpoint that the reference places in the CRC Participant group.